The signature endpoint is the server route from which a Zoom Meeting SDK frontend obtains its signature. Under "Confirm Routing and Base Path," the Meeting SDK 5-Minute Preflight Runbook in the partner-built Zoom plugin of Anthropic's knowledge-work-plugins repository says this endpoint must be reachable from the frontend, and it recommends a same-origin proxy. For deployments under a subpath, it adds that fetch URLs and reverse proxy rewrites should be verified.